**Q: Cost report via Google Cloud, Anthropic managed: what URL, and what goes in the auth header?**

For the beta Get Cost By Dimension endpoint on Google Cloud (Anthropic managed), the host is `claude.googleapis.com`, and the bearer token is a gcloud application-default access token:

```bash
curl -G https://claude.googleapis.com/v1/projects/$ANTHROPIC_GOOGLE_CLOUD_PROJECT/locations/global/claudeOrganization/invoke/v1/organizations/analytics/cost \
    -H 'anthropic-version: 2026-10-21' \
    -H 'anthropic-beta: analytics-usage-cost-2026-08-24' \
    -H "Authorization: Bearer $(gcloud auth application-default print-access-token)" \
    -d 'starting_at=2026-09-01T00:00:00Z'
```

The path contains your project, taken from `ANTHROPIC_GOOGLE_CLOUD_PROJECT`, then `locations/global/claudeOrganization/invoke`, and then the endpoint's own path, `/v1/organizations/analytics/cost`. The shell runs `gcloud auth application-default print-access-token` and places its output in the `Authorization` header. The `anthropic-version` and `anthropic-beta` headers match those in the direct Claude API example.